company-lookup is one of the skills in the Grasp plugin for Claude. It applies when the current task is to resolve, validate or analyze one specific company in Grasp. Typical cases include understanding a named target, a buyer, a reference company or a sample company. Its scope is a single company, in contrast to skills in the same plugin that work with long lists or tables.